A `source` of `./` for one plugin in `marketplace.json` places every other plugin in that repository inside that plugin's folder. For a Claude Team or Enterprise organization that syncs a plugin marketplace repository, this matters because members who can see the outer plugin can read the inner plugins' files. Give each plugin its own folder instead, such as `./plugins/legal` and `./plugins/finance`. Moving the files doesn't clean up history: the outer plugin's earlier versions still contain them.